**Questions developers ask about eval runs in `/claude-api hillclimb`**

`/claude-api hillclimb` improves a Claude-powered app in rounds: change something, run a fixed eval, read the results, repeat. The program that executes the eval is called the runner, and round N keeps its files in a directory named `vN/`.

*Why doesn't the conversation freeze while the eval runs?*
An eval can last anywhere from minutes to hours, so the runner starts as a single `Bash` call with `run_in_background: true`. The session stays open for questions, and a completion notification arrives when the runner exits.

*Wouldn't a subagent free the conversation just as well?*
The loop doesn't use one for this. What gets launched is the eval command itself, with no `Agent` wrapped around it.

*How far along is my run?*
The eval scaffold's runner prints a line shaped like `k/N done ... ~Ns left` every 30 seconds and copies it to `vN/progress.txt`. That one line is the status answer.

*Does background mode apply to headless use?*
It depends on whether the session outlives the launch. A one-shot `-p` run stops background work when it ends, so there the eval has to run in the foreground. An SDK session that stays open launches the eval in the background, just as an interactive session does.

*The runner was stopped at its time limit. Is the finished work lost?*
No. Resume is idempotent per (case, rep), meaning per eval case and repetition. Issuing the same command again continues from the point where the run stopped. The same remedy applies when a run ends with result rows missing.